The monitoring for a military-history discussion bot counts how often long chats get condensed by reading why each response ended. Some sessions clearly hit the limit yet never appear in the count.

The check `stop_reason == "compaction"` has a gap. Under threshold compaction, the beta Messages API feature enabled by the `compact_20260112` edit, a blocked summary produces `stop_reason` `"refusal"`, so that test never fires. The dependable signal is a block with `type == "compaction"` in `response.content`. In Python:

```python
compaction_block = next(
    (block for block in response.content if block.type == "compaction"), None
)
if compaction_block is not None:
    print("summary" if compaction_block.content is not None else "no summary")
```

Finding the block shows that compaction was attempted, and its `content` shows whether a summary exists. With `pause_after_compaction`, code should replace the stored history only when `content` is not `None`, and otherwise continue with the full history.